**Design note: a shared error classifier for a TypeScript app on the Claude API**

Our web app calls the Claude API from several routes through the Anthropic TypeScript SDK. One function turns a caught error into a label, using `instanceof` tests against the SDK's typed exception classes.

```typescript
function classify(err: unknown): string {
  if (err instanceof Anthropic.NotFoundError) return "not-found";
  if (err instanceof Anthropic.BadRequestError) return "fix-request";
  if (err instanceof Anthropic.UnprocessableEntityError) return "fix-request";
  if (err instanceof Anthropic.RateLimitError) return "rate-limited";
  if (err instanceof Anthropic.APIConnectionError) return "network";
  if (err instanceof Anthropic.APIError) return "other-api-error";
  return "unknown";
}
```

**Why the network test precedes the last API test.** In TypeScript, `APIConnectionError` is a subclass of `APIError`, so an earlier `APIError` test would absorb it. Python differs: there the connection class is a sibling of `APIStatusError` and may be caught last.

**Why the fallback is `APIError`.** The TypeScript SDK has no `APIStatusError`. Python and Ruby have both `APIError` and `APIStatusError`, PHP has `APIStatusException` and `APIException`, Java's base is `AnthropicServiceException`, and C#'s is `AnthropicApiException`.

**Keeping labels aligned with backend services.** A 404, which a bad model ID can cause, is `NotFoundError` in TypeScript, Python and Ruby, `NotFoundException` in Java and PHP, and `AnthropicNotFoundException` in C#. The "fix-request" label covers statuses 400 and 422. Python and Ruby use the same two names as TypeScript, `BadRequestError` and `UnprocessableEntityError`. Java and PHP use `BadRequestException` and `UnprocessableEntityException`, and C# uses `AnthropicBadRequestException` and `AnthropicUnprocessableEntityException`.